Kwame, a clinic student, needs a type of filing that nobody on his team has prepared before, and the clinic's templates have nothing like it. He asks the AI drafting tool anyway.

The draft skill of the legal-clinic plugin, in Anthropic's claude-for-legal repository, gives Claude wording for this case: "The clinic's templates don't include [X]. I can attempt a draft from general principles, but flag this heavily — it hasn't been tuned for your practice area or jurisdiction. Better to ask [Professor] if there's an existing template."

Kwame has two routes. He can accept a draft built from general principles, which is heavily flagged because it has not been tuned for his practice area or jurisdiction. The route that the skill calls better is to ask his professor whether a template already exists.